**A plugin went missing from a Bundle: where is the change logged?**

Suppose a pipeline sends a stale plugin list to a Claude Tag Bundle, the set of tools Claude uses in attached Slack channels and workspaces. Since an update through the beta Claude Tag API (Claude Enterprise organizations only) removes every plugin it omits, a plugin that someone had just added in claude.ai disappears. That update is not silent. A change to a Bundle's plugins is recorded as a Claude Tag Activity Feed event, so the Activity Feed is the place to look for it.